**I've built agents before, and changing models always meant retuning everything. Does Cognition hit the same thing with Devin?**

Yes. CEO Scott Wu told Anthropic that every time Cognition changes which model handles which part of Devin's workflow, the harness, meaning the infrastructure around the model, has to change with it. He listed prompts, tool definitions, context management, trajectory monitoring (detecting when an agent goes off track and steering it back), and guardrails as all tuned to the specific model behind them. Wu called keeping that surface stable while the model mix evolves a constant engineering investment, and said roughly 50 to 70 engineers work on the model integration surface across the full product.